`add_message` in the Claude API Rust SDK (beta) appends a turn to message request params, and chaining it twice continues a conversation. The first call adds Claude's reply (`message`), and the second adds the next user turn:

```rust
let params = params.add_message(message).add_message(MessageParam::user("..."));
```

Three kinds of reply should not be added: an empty one, a refused one, and one that was cut off in a tool call.